A refused credential in the beta Claude Tag API for Claude Enterprise organizations may have a bad host or path entry. Schemes, ports, IP addresses, dotless names, and a lone `*` all fail. So do wildcards spanning unrelated owners (`*.github.io`, `*.com`) and hosts beyond any credential's reach, Anthropic's own among them. Overlap with a port 443 block entry also fails, whichever of your Bundles holds that entry and even if it concerns just certain paths or methods. Those checks apply to `allowed_hosts`. In `path_prefixes`, an entry must begin with `/` and can't be only `/`.